**My agent's `web_fetch` calls return errors, but the session keeps running and my own domain lists look right. What else controls the tool?**

Check your organization's settings. An administrator can turn off web search or web fetch, or restrict their domains, on the Capabilities page of the Claude Console, and those settings also apply in Claude Managed Agents (beta) sessions.

When a tool is turned off, its calls return an error result to the agent and the session continues, which matches your symptom. When domain restrictions are set instead, a search result or fetched URL must pass both the organization's restrictions and the tool's own domain lists.